Task 5 (Report Assembly) of Anthropic's initiating-coverage skill includes a "NEVER" list for the final equity research report. It bans four stand-in phrases: "This section would include...", "Charts would be inserted here...", "See financial model for details..." and "For brevity, we'll summarize...". The list also prohibits skipping sections to conserve tokens, creating abbreviated versions, and referencing external files instead of including their content.